A project-management vendor hears that some customers are offered quick account creation when adding its connector, while others never are. The offer is the **Continue with Claude** dialog box of sign-up from your connector, part of signing in with Claude (a Beta Service), and the person's account can suppress it.

Claude displays no dialog box when:

* The person already has the connector and completed sign-in to the product. Removing the connector and adding it again brings the dialog box back.
* The person belongs to a Claude Enterprise organization.
* The person is adding the connector for their whole Team organization. Members get the dialog box when they first connect.
* An admin manages how members sign in to the connector.

One exception explains a confusing result: the connector's test page on claude.ai can display the dialog box for Enterprise accounts too.